**Writing your first client for a self-hosted Claude Managed Agents server with Claude's help**

You have a release archive of self-hosted Claude Managed Agents and want a script that creates an agent and starts a session on your own server. This sequence uses Claude as an assistant.

1. **Find the operator guide.** The archive for each release contains `operator-guide.md`, written for that version. Take the copy from the release that you are installing.

2. **Have Claude read it.** With the guide read, Claude can help you configure the server, run the server, and write code that connects to it. A request might be: "Read `operator-guide.md`, then help me configure this server and write a script that starts a session on it."

3. **Complete setup and keep the key it produces.** Setup generates the server API key. Three kinds of callers hold it: your applications, the `ant` CLI, and the admin CLI (`cma-server-admin`). Each uses it to authenticate requests to the server.

4. **Check which key the script uses.** Your server has the same API as the service that Anthropic hosts, so the SDK works with it. The credential differs. Where a client of the hosted service presents a Claude API key, a client of your server presents the server API key, which fills the same role. If the draft script authenticates with a Claude API key, change it.

5. **Repeat the first two steps when you upgrade.** You install each release yourself, and the new archive brings a guide for the new version. Give Claude that copy before asking for more help with the server.